**Prompt caching and effort: two kinds of cost lever**

Prompt caching and effort both reduce spend on the Claude Platform, but they belong to separate categories. Prompt caching is a free win, so the bill falls and quality stays where it was. Effort is a tradeoff, so gains in latency and cost are paid for with intelligence. On the cost-to-intelligence frontier, the curve along which one quantity buys the other, caching moves a workload toward the frontier and effort moves it along the frontier.